**Q: I've been filling my skill's description with how it works internally, step by step, so the agent understands it. Is that the right material?**

It's the wrong emphasis. An Agent Skills `description` should focus on user intent, meaning what the user is trying to achieve, and not on the skill's internal mechanics.

The agent matches the description against what the user asked for. Someone who says "my boss wants a chart from this data file" is stating a goal, and a description written around goals like that gives the agent something to match. A description of your implementation talks about things the request doesn't. Rewrite yours around the outcomes people want from the skill. The agent reads the full `SKILL.md` and follows its instructions once the skill triggers.